A new operations hire at a publishing house inherits the company's Claude organization from a colleague who left few notes. He is writing down how everything is configured, and an old script contains two requests to the same address that he cannot tell apart:

```
GET  /v1/organizations/compliance_settings
POST /v1/organizations/compliance_settings
```

The Claude API beta reference explains the pair. The `GET` request is Get Compliance Settings, which retrieves the organization's Compliance Settings. The `POST` request is Update Compliance Settings, which updates them. The path is identical and holds no ID to fill in, so only the HTTP method separates reading from changing. Since he wants a record of the current state, he runs the `GET` line and leaves the `POST` line alone until he has a change to make.